Between five and seven emerging trends are requested when Anthropic's research-agent demo studies a market. Each trend gets a fixed treatment: an account of what it is, the reason it is happening now, who is driving it, the evidence for it, and its projected impact. The top 5-7 limit and these per-trend points are set by the `/market-trends` slash command in the GitHub repository anthropics/claude-agent-sdk-demos.